Agents, sessions, environments and deployments in Claude Managed Agents (beta header `managed-agents-2026-04-01`) cannot be created or updated through the Claude API from a `limited` cloud sandbox once the restriction reaches it. Running or unpausing a deployment is rejected too. Ownership of the key changes only the status code: 400 for the session's organization, and either 400 or 403 for another organization. These errors reach sandboxes in stages from December 14, 2026, so move the calls even if they succeed now.